**Limits of the send-to-user tool and the wait answer text**

The send-to-user tool lets Claude message the user while async tool calls run on the Claude API. The recommended text for answering a wait call, which is Claude's call to the `wait` tool, serves a related aim. Both raise the chance that the application receives Claude's reply or report, and neither guarantees it: Claude can still write text and then call `wait`. On Claude Fable 5, the recommended text helps less than it does on the other models.